The Harvest plugin for Claude lists four invoice tools and four expense tools. The invoice tools are `create_invoice`, `create_invoice_from_tracked_time`, `get_invoice` and `list_invoices`. The expense tools are `create_expense`, `get_expense`, `list_expenses` and `list_expense_categories`. The plugin acts as the signed-in person, so a member cannot use it to read a money figure that their Harvest role hides.